**Design note: certificate pinning between Claude Code and the Claude apps gateway**

A trusted Claude apps gateway, the self-hosted server that developers sign in to from Claude Code, can push settings that run commands on developer machines. The Claude Code CLI handles trust in the gateway's TLS certificate through pinning: on first connect it fingerprints the gateway's TLS leaf certificate and remembers that fingerprint per hostname.

**Where the pin applies.** The CLI rechecks it during sign-in, on silent session refreshes, and when fetching managed settings. Inference requests are different, since they use standard TLS validation without the pin. Requests routed through an HTTPS proxy skip the pin check, so the gateway host belongs in `NO_PROXY`, which keeps that traffic direct.

**What the developer compares.** The `/login` prompt displays the first 16 characters of the SHA-256 fingerprint, in lowercase hexadecimal with no colons. Administrators should publish the expected fingerprint next to the gateway URL so that developers have a value to check against. This command prints the full fingerprint in the same form from the certificate file:

```bash
openssl x509 -noout -fingerprint -sha256 -in cert.pem | cut -d= -f2 | tr -d : | tr 'A-F' 'a-f'
```

**What a new certificate costs.** A rotation or renewal is visible to users. Publish the new fingerprint beside the current one before making the change. Afterward, developers who signed in through `/login` must run `/login` again and accept the trust prompt. Where the gateway policy includes settings that need approval, each developer also sees that approval dialog a second time after accepting the new certificate.